**The `path` field of a Claude Agent SDK plugin entry**

`path`, in each entry of the Claude Agent SDK's `plugins` option, locates a Claude Code plugin on the local file system. It accepts two forms. A relative path such as `"./plugins/my-plugin"` is resolved relative to the `cwd` option. An absolute path such as `"/home/user/plugins/my-plugin"` is a full file system path that spells out the whole location.